`summarize-channel`, the command in the partner-built Slack plugin (anthropics/knowledge-work-plugins) that summarizes recent activity in a Slack channel, includes an instruction for quiet channels. Its sixth and final step reads: "If the channel has very little recent activity, say so and note the last time a message was posted." The instruction applies on the condition that recent activity is very low.